**`timeFormat` and `timeZone` settings in Claude Code**

The `timeFormat` setting, labeled "Time format", and the `timeZone` setting arrived in Claude Code 2.1.257 on September 1, 2026. They applied to two places where Claude Code prints the time: the turn-end clock and the timestamps in the transcript view. Four kinds of format were offered: 12-hour, 24-hour, 24-hour UTC, or a strftime pattern for a custom layout.